Copying a colleague's Amazon S3 checklist seemed like a shortcut for the developer of a library catalog search assistant. Her organization uses Google Cloud Storage, though, and she can't tell whether "bucket, key, roles" is the full list for letting Anthropic write workspace data there.

It is one item short. For customer-owned storage in Enterprise Frontier Safeguards (EFS, in beta) on Google Cloud Storage, you create four things in your own cloud account: the bucket, an encryption key, custom roles, and grants to Anthropic's accounts. The key encrypts the bucket. The grants are what give Anthropic access to it, whereas on Amazon S3 the roles do that job.

She adds the grants to her checklist. She can remove Anthropic's access later, but for Sealed Safety Data (encrypted prompts, responses, and model reasoning), requests in the affected workspace may then be refused until access is restored.